**Briefing: the TravExp plugin in the Claude marketplace**

TravExp is a travel-planning plugin listed in the Claude marketplace at claude.com/marketplace/plugins/travexp. Its tagline is "Create rich, interactive travel itineraries." An itinerary is a plan for a trip, and with TravExp a user plans that trip directly in Claude.

*What shapes an itinerary.* According to the TravExp listing, the plugin tailors each itinerary to three things: the user's preferences, the destination and the time of year.

*How a trip begins.* The listing describes two starting points. A user with nothing planned yet can start fresh with a new trip plan. A user who already has an itinerary that Claude generated can have it transformed into what the listing calls a TravExp experience. The listing says this works for any Claude-generated itinerary and happens instantly.

*Where the work continues.* Planning does not have to end in Claude. The listing states that the user can go on refining the journey on TravExp itself, and that getting there takes one click.

*What the plugin contains.* Two tools appear on the marketplace page, under these exact names:

- `generate_itinerary`
- `text_to_itinerary`

*How to get it.* The marketplace page for TravExp carries an "Add to Claude" link, which opens in a new tab.